**Q: Is there something from Credit Karma that works inside Claude? I keep hearing people mention it.**

Yes. Intuit Credit Karma is listed as a plugin in the Claude marketplace, at claude.com/marketplace/plugins/intuit-credit-karma, and the page has an "Add to Claude" button for adding it. Its tagline reads "Credit score factors & insights," and the description opens with the statement that Credit Karma "helps you understand your credit health." In practice, the listing presents the plugin as a way to look at what drives a person's credit score and how they stand on each of those drivers.